The `reseal` command of the `cma-server` binary encrypts secrets that are still unencrypted in self-hosted Claude Managed Agents. On Docker Compose, when a rollback logs `no encryption key is configured`, you run it from the new Compose directory after starting the server. The `case` statement picks `linux_amd64` or `linux_arm64` from the output of `uname -m`:

```bash
docker compose up --build -d cma-server
docker compose exec cma-server sh -ec '
  case "$(uname -m)" in x86_64) plat=linux_amd64 ;; aarch64) plat=linux_arm64 ;; esac
  exec "/opt/cma-server/bin/$plat/cma-server" reseal -config /etc/cma-server/config.yaml'
```